To locate where a Zoom Meeting SDK for Windows app breaks, test the stages in sequence and stop at the first one that fails: compilation, then authentication, then joining the meeting, then video capture. A project that compiles but cannot authenticate goes to "Authentication Issues", and one that passes all four checks is "all set". This ordering comes from the diagnostic flowchart in the Zoom plugin's Windows checklist, published in the knowledge-work-plugins repository from Anthropic.